A learning and development manager at a retail chain knows that one-on-one tutoring works but can't afford a tutor for each of thousands of employees. Section, an AI workforce transformation company, addressed that problem with ProfAI, which Anthropic's case study described Section as launching through its partnership with Anthropic. ProfAI is an AI-powered coach that runs on Claude and delivers personalized, contextual learning at scale. Section COO Taylor Malmsheimer described the result in these words: "With AI, we've been able to recreate the value of a personal, 1-on-1 tutor for every single student." That assessment is Section's own view of its product.